**The April 15, 2024 Consumer Terms of Service update: four key changes**

The update to Anthropic's Consumer Terms of Service that took effect on April 15, 2024 made four key changes:

1. It enhanced clarity by reorganizing and simplifying the terms.
2. It updated the definition of "Providers" to include Anthropic's affiliates, licensors, distributors, and service providers.
3. It clarified the terms on software updates, including that Anthropic may offer automatic updates.
4. It clarified that Anthropic's software may include open source software and described how open source license terms interact with the Consumer Terms of Service.